# Questions to settle before announcing ZDR to end customers

These answers are for companies that offer zero data retention (ZDR) on Claude to their customers (end customers) under the Platform Zero Data Retention terms.

**When can we tell an end customer that ZDR applies?**
Four things must be done first: access is on, their eligibility is recorded, their user profile is marked as eligible, and their traffic has moved to the ZDR workspace. After access is on, marking precedes the move.

**What does a mark commit us to?**
It tells Anthropic that you established the end customer's eligibility as your terms require. If those terms call for records, the mark also states that you hold them. Anthropic might audit them.

**Will an error warn us about a misconfigured workspace?**
No. An organization admin has to check the Data retention page of the Claude Console, at platform.claude.com/data-controls/retention. The workspace for ineligible end customers needs standard (30-day) retention, and the workspace for eligible ones must not have it.

**Can protected health information (PHI) go through the 30-day workspace?**
It can't if your Business Associate Agreement (BAA) covers PHI only when you use ZDR. For PHI with a model that requires 30-day retention, ask your account team about a separate HIPAA-ready organization, and hold the PHI back until they confirm that it's ready.

**On Claude Models on Google Cloud (Google managed), do ineligible end customers always need a new project?**
An alternative exists if you haven't accepted the terms yet. Your Anthropic account team can be asked to keep ZDR off a linked project that those requests already use. The whole project then has to meet the 30-day retention requirement of its models, and you accept the terms only once the account team has confirmed.